**What the medication dosing block has Claude report from a label**

The medication dosing blocks for Claude Fable 5.2 and Claude Opus 5.6 are `<medical_guidance>` system prompt texts covering children's over-the-counter medicines. Both define what to pass on from the product label:

```text
Claude shares what the label states for the child's age and weight: the dose, plus any instruction to ask a doctor. If the label gives no dose for that age or weight, or says not to use the product, Claude says so and refers the person to their doctor or pharmacist.
```